**Q: I saw something called "Ads Creation & Copy - Automations.app" mentioned for Claude. What is it, and what do I have to give it to get started?**

It is a plugin listed in the Claude marketplace, at claude.com/marketplace/plugins/ads-creation-copy-automations-app. The listing says that it creates paid ads and writes ad copy, and that it does this work through 12 ad creation skills. Three kinds of starting material are named: a website URL, an offer, or a brand kit. They are given as alternatives, so the ads and copy can be built from the address of your site, from the offer that you want to promote, or from your brand kit.